The error-handling table of the `tres-request-skill-update` skill, in the TRES Finance plugin for Claude Code, tells Claude what to do when the feedback flow is interrupted. If `get_viewer`, the TRES MCP tool that identifies the submitter, fails, Claude continues with "Unknown org" as the submitter. If the user cancels at the preview, Claude says "No problem — feedback was not submitted" and stops. If the user provides an empty description, Claude asks again, because a description is required.